Two detectives in the same office are each emailing Anthropic for records related to Claude accounts. One case file contains an NCMEC report with its own identifier. The other case has no such report, and that detective wonders whether her email is incomplete without one.

Among the information Anthropic asks for in a law enforcement request is the NCMEC report identifier, and it is marked as needed only if applicable. The first detective copies the identifier from his report into the email. The second leaves it out, since none applies to her matter, and supplies the remaining details. Both must be authorized to gather evidence in connection with an official investigation to use this route, and Anthropic PBC discloses account records solely in accordance with its Terms of Service and applicable law.